# Pre-Transfer Checklist for claude-desktop-buddy Character Artists

This checklist covers custom GIF characters for claude-desktop-buddy, the ESP32 desk pet that Anthropic built as an example device for the Claude desktop apps. A character ships as a folder called a character pack.

**Artwork**
- Each GIF is 96px wide. A height of up to about 140px remains on the 135×240 portrait screen.
- The crop is tight. Transparent margins use up screen and shrink the sprite.
- Mixed-size originals have gone through `tools/prep_character.py`, which accepts source GIFs at any size and produces a 96px-wide set with the character scaled identically in every state.

**Manifest**
- The folder contains `manifest.json` with a `name`.
- The `colors` object gives hex values for `body`, `bg`, `text`, `textDim` and `ink`.
- The `states` object maps `sleep`, `idle`, `busy`, `attention`, `celebrate`, `dizzy` and `heart` to GIF files. Compare against `characters/bufo/`, the working example.

**Size**
- The entire folder is under 1.8MB. According to the README, these gifsicle settings typically cut 40–60%:

```bash
gifsicle --lossy=80 -O3 --colors 64
```

**Transfer**
- Over BLE (Bluetooth Low Energy), drag the folder onto the drop target in the desktop app's Hardware Buddy window. The app streams the pack, and the stick enters GIF mode live.
- Over USB, which skips the BLE round-trip while iterating, use the flashing helper. It stages the pack into `data/` and then runs `pio run -t uploadfs`:

```bash
tools/flash_character.py characters/bufo
```

**Undo**
- Settings → delete char returns the stick to ASCII mode, where it shows one of the built-in ASCII pets.